**Catching up an old streaming client**

Noah inherited a C# event viewer pinned to version 12.30.0 of the Anthropic C# SDK. Two tickets are open: the viewer has no handling for system messages in a stream, and a teammate keeps pasting a dated header string for agent memory into requests by hand.

Each ticket maps to one release. Version 12.31.0 (2026-06-24) added client support for `system.message` streaming events. Version 12.35.0 (2026-07-02) added the `agent-memory-2026-07-22` beta header.

Upgrading to 12.35.0 or later gives Noah both. He can then add a handler for `system.message` events and use the SDK's own value for the beta header. The date inside the header name, 2026-07-22, is part of the identifier and differs from the release date of the SDK version that added it.